When Claude Code runs in `default` permission mode and asks before editing a file inside the working directory, no `category` value of the OpenTelemetry `claude_code.safety_event` names that check. Any permission prompt in this position is called a prompt with no category. The term matters when reading telemetry from v2.1.307 through v2.1.311, the only versions that send the event: a call approved at such a prompt has to be checked through its `tool_decision` event, while one that someone declined is categorized as `"user_rejected"`.